**How routines get into the Slack channel**

Routines, meaning standing tasks such as "watch #ci-alerts" that run on a schedule or trigger, go live only when a person pastes them into Slack. Claude supplies the text as short messages that already carry the team's real channel and tool names, and the person adds them singly, starting with the smallest scope. A check that the channel can really read the repo comes before any of this. The procedure is Phase 4, Install, of the On-Call Kit in Anthropic's anthropics/oncall-kit repository.